**What comes with letting Claude choose its steps**

Higher cost, errors that can compound, and more difficult testing come along when a feature lets Claude select its own steps and tools. The testing difficulty has the same origin as the usefulness, namely the freedom to choose. A run may also continue through many steps, which requires the developer to place a degree of trust in the decisions made along the way. On Claude Platform, the build with these trade-offs is the agent.